Admin API methods in the Anthropic Rust SDK have to be turned on before you can use them. This affects anyone writing Rust to connect a Google Cloud Storage bucket as customer-owned storage for Enterprise Frontier Safeguards, a beta feature of Claude Platform, because the scripted setup requests go through the Admin API. Enable them by adding the `anthropic` dependency with its `admin` feature: `cargo add anthropic --features admin`.